**Do I have to memorize the slash commands to use the Lovable plugin in Claude Code? I never remember that kind of thing.**

No, ordinary language works too. With the Lovable plugin installed, you can write a request such as "deploy my Lovable project" or "check the database status for my app", and the plugin's tools will handle it. The slash commands, `/lovable:build` for new apps, `/lovable:iterate` for changes and `/lovable:db` for the project's Cloud Postgres database, are still there when you want them. Asking naturally is simply a second way to get the plugin's tools working on your Lovable project.